**Different settings for a few Claude API calls in Java**

Sometimes a handful of requests need another base URL or retry count while the rest of the application keeps its usual configuration. Building a second client in the Anthropic Java SDK would bring new connection and thread pools. To keep the existing pools and leave the original object unchanged, derive a variant with `withOptions()`, which clients and services both offer. Here `client` is an existing `AnthropicClient`:

```java
AnthropicClient clientWithOptions = client.withOptions(optionsBuilder -> {
    optionsBuilder.baseUrl("https://example.com");
    optionsBuilder.maxRetries(42);
});
```

Afterward, `client` still has its earlier base URL and retry setting.